Unrequested tests, extra documentation and an occasional change to how an existing feature works can all follow from one prompt line on Claude Fable 5.2. Anthropic observed these effects on small coding tasks, together with roughly 70 to 80 percent more output tokens. They came from the ownership sentence, which is added to encourage structural improvement:

```text
You are the owner and long-term maintainer of this codebase, and its design is up to you.
```